The clangd-lsp plugin, which brings the C/C++ language server clangd to Claude Code, lists nine supported file extensions in its README in Anthropic's `anthropics/claude-plugins-official` repository:

`.c`, `.h`, `.cpp`, `.cc`, `.cxx`, `.hpp`, `.hxx`, `.C`, `.H`

Uppercase `.C` and `.H` appear as their own entries, separate from lowercase `.c` and `.h`.